**Data on millions of companies**

Millions of companies, plus the people behind them: that is the coverage claimed for one proprietary dataset that Claude users can reach through the Claude marketplace. With it, users can search for startups and companies, enrich them and research them. The data belongs to Harmonic, and the coverage claim comes from the Harmonic listing on claude.com, which can be added to Claude.